# Briefing for a lawyer reviewing an amendment-history summary

**Subject:** Mode 1 output (the summary of all changes) from the amendment-history skill, commercial-legal plugin, Anthropic's claude-for-legal repository.

**Handling.** The base agreement and amendments behind the summary are often privileged or confidential in their own right, and the summary takes on the same status. It should arrive with the work-product header from `## Outputs` in `~/.claude/plugins/config/claude-for-legal/commercial-legal/CLAUDE.md` at the top. Keep it inside the privilege circle, file it with other privileged materials, and remove the header before delivering it externally.

**Verifying findings.** The skill requires an inline section reference on every finding, so each one can be checked against the contract directly. Where a clause covers multiple sections or its number changed, all references should be listed. The skill illustrates this with "Indemnification (§9.1 base; §9.1 restated in Amendment 5)".

**Reading an amendment entry.** Each entry lists material changes of three kinds: a changed provision, with its earlier and current content in plain English; an added provision, with what it does; and a deleted provision, with what was removed and why it matters. An entry may have no purpose line. The one-sentence purpose has to come from the recitals or be clear from context, and Claude is instructed to leave it out instead of guessing.

**Watch items.** This part of the summary collects anything that looks inconsistent. The skill names four examples:

- an amendment modifies a provision that had already been deleted;
- two amendments contain contradictory language;
- a party's name changed with no formal assignment;
- a provision's section number shifted between documents.

Section references are required on every one of these flags.